# Worked example: Claude Code after a project moves

Mira renamed her project folder from `~/code/shop` to `~/code/shop-api`. She also keeps a git worktree, a second checkout of the same repository, at `~/code/shop-hotfix`. Over one afternoon Claude Code showed her four messages.

**A review that wouldn't start.** She typed `/ultrareview` and got a message containing `but its shell has moved to`. The same text can come from `/code-review ultra`. The fix is a new session in the repository to be reviewed, so she started one in `~/code/shop-api`.

**A symlink inside `.git`.** Next came `git could write through a symbolic link in it`. Mira remembered turning `.git/index` into a symlink herself. When you made `.git/index` or an entry in `.git/objects` a symlink, the remedy is to replace the link with a copy of its target, and she did that.

**A lookalike folder.** Running `claude purge` to clear local data, she saw `Sessions stay for a folder with a similar name`, naming `~/code/shop`. That folder should be purged only if it is this project's old path. It was, so she ran:

```bash
claude purge ~/code/shop
```

Had it been an unrelated project, she would have skipped this command.

**Worktree transcripts.** The purge also reported `Transcripts stay for sessions in <path>`, with her worktree as the path. A related wording is `Transcripts may stay for any git worktrees`. For either message, each worktree must first be checked to confirm that it belongs to this project. Hers did, so she finished with:

```bash
claude purge ~/code/shop-hotfix
```